SlickTrip, the travel plugin in the Claude marketplace, notifies users by email or text message. Two events trigger a notification: the price of something the user is tracking drops, or a seat the user is tracking opens up. The message follows from an alert the user set earlier, which SlickTrip keeps checking on its own.